`bypassPermissions` is the Claude Code permission mode that disables most permission prompts and safety checks, so tool calls execute immediately. That includes writes to protected paths, the small set of paths holding repository state and Claude's own configuration. Use the mode only in isolated environments such as containers, VMs, or dev containers without internet access, where Claude Code cannot damage your host system.